`checkout` is an optional field on the `github_repository` resource that mounts a repository in a Claude Managed Agents (beta) session. It accepts a branch, written `{"type": "branch", "name": "main"}`, or a commit, written `{"type": "commit", "sha": "..."}`. When it is omitted, the repository's default branch is checked out. C# and Go spell it `Checkout`. A Python example:

```python
{
    "type": "github_repository",
    "url": "https://github.com/org/repo",
    "checkout": {"type": "branch", "name": "main"},
}
```